**Isolating a session when the prompt box is centered**

If the prompt box of the Claude Desktop Code tab is in the middle of the window and you want the session in an isolated Git worktree, there are three routes. Normally, the toggle is at the foot of the **Runs on** menu. For a session with several folders, go through **Runs on**, then **Branch**, then the folder you want isolated, and find the toggle at the end of its branch list. Where a saved local or SSH environment hides **Runs on**, make it that environment's default. The toggle is called **Worktree** in each case.